For the end-of-season audit, a ski resort's developer wants the auditors' tool to look at the lift-pass agent's conversations without starting, changing, shelving or erasing any of them. The agent runs on Claude Platform on AWS, where each API route maps to an AWS IAM action. Blocking every write route under `/v1/sessions` takes a deny on four actions:

```text
aws-external-anthropic:CreateSession
aws-external-anthropic:UpdateSession
aws-external-anthropic:ArchiveSession
aws-external-anthropic:DeleteSession
```

`UpdateSession` belongs on the list because it covers every write to an existing session's events, resources or threads. One gap remains after all four are denied. If the tool's principal (the AWS identity making the calls) also holds `ProcessEnvironmentWork`, it can still stop a session that runs in a self-hosted environment. That action is meant only for principals that run self-hosted environment workers.